Claude Opus 5.6 must be offered on your platform before any migration work makes sense, so confirm that first. Next, change the model ID in your Messages API requests to `claude-opus-5-6`, and update every SDK, framework, or gateway that has to recognize the new ID. These steps hold for all starting models. One more applies if you have ZDR (zero data retention) or use a cloud platform: meet the model's data retention requirement.